Category definitions set the quality of ticket routing with Claude. Claude's ability to route support tickets effectively within a system is directly proportional to how well that system's categories are defined. For this reason, accurate classification depends crucially on a well-defined list of user intent categories, the labels that capture what each customer wants, such as account management or technical issue.